To look back at what a meeting decided, check its action items, read the transcript, or get a summary of its recap, a user does not have to leave Claude, according to one Claude marketplace listing. The listing's words are "find and summarize meeting recaps, revisit key decisions and action items, and access transcripts." That plugin is Calendly.